**Can I stop websites and other apps from launching Claude Desktop through links? Will that break anything?**

Turn on `disableDeepLinkRegistration`. This boolean key for Claude Desktop on third-party (3P) deployments is false by default and has been available since version 1.6889.0. It stops external apps and websites from opening Claude Desktop via claude:// links.

One feature goes away with it. The Claude tab no longer offers sign-in to a connector that a plugin brings, because that sign-in returns to the app by a claude:// link. Before enabling the key, check whether your users need to sign in to connectors from plugins in the Claude tab.